**`sessionIdGenerator: undefined` (MCP TypeScript SDK)**

`sessionIdGenerator: undefined` is the setting that turns on stateless mode in the TypeScript SDK for the Model Context Protocol (MCP). With it, the server generates no session ID.

```ts
sessionIdGenerator: undefined
```

SEP-2567 (created 2026-03-11), the proposal that removes protocol-level sessions and the `Mcp-Session-Id` header from MCP, cites this setting as one example of a stateless mode that official SDKs already offered. The Python SDK uses a different setting, `stateless_http=True`, for the same purpose.